A skill whose file is called `README.md` instead of `SKILL.md` is one thing to look for when part of a Claude Code plugin fails to load. Other suspects are a file in the wrong directory or with the wrong extension, a syntax mistake in the YAML frontmatter of a command, agent or skill, and a plugin that has not been enabled in Claude Code settings. This checklist appears under "Component not loading" in the troubleshooting guidance of Anthropic's plugin-structure skill, part of the plugin-dev plugin.